Under its Diversity heading, the people-report skill from Anthropic's human-resources plugin (knowledge-work-plugins repository) names four key metrics. One is representation by level, team and function. Another is pipeline diversity, meaning the hiring funnel broken down by demographic. The remaining two are promotion rates by group and pay equity analysis.